**Q: I track spend on the Claude Messages API. Since `output_tokens_details` is more granular, I assume it replaces `output_tokens` as the billing figure. Correct?**

It doesn't. In the `MessageDeltaUsage` object, `output_tokens` remains the inclusive, authoritative total used for billing. The `output_tokens_details` field is a read-only breakdown of those output tokens by category, provided for observability. It can show, for example, how many of the billed output tokens were spent on internal reasoning that may have been summarized before being returned to you.

The field's type is an `OutputTokensDetails` object or null, so it may hold no breakdown at all. Use `output_tokens` for the billed total and `output_tokens_details`, when it isn't null, to see where those tokens went.